A variable declared inside a Java try block is gone when the block ends, and that scoping rule shapes how Claude streaming code is laid out. The block holds the `StreamResponse<RawMessageStreamEvent>` returned by `client.messages().createStreaming(params)` and reads it to the last event. The finished message is requested afterwards with `accumulator.message()`, a call that throws for an incompletely read stream. For that order to work, the Anthropic Java SDK pattern puts this line above the `try`:

```java
MessageAccumulator accumulator = MessageAccumulator.create();
```